**Q: Behind a corporate TLS proxy. Do I need extra certificate setup for Claude Code?**

By default, no, from version 2.1.101 onward. That release made Claude Code trust the operating system's CA (certificate authority) certificate store by default, so that enterprise TLS proxies work without extra setup. If you would prefer that Claude Code not rely on the OS store, an environment variable restricts it:

```bash
CLAUDE_CODE_CERT_STORE=bundled
```

With the value `bundled`, Claude Code uses only its bundled CAs.